# Glossary: Terms for Thinking Blocks Sent Back to the Claude API

**Prefix.** The content that stood before a thinking block when Claude wrote it: `system`, `tools`, and every earlier message.

**Model with preserved thinking.** One of nine models: Claude Fable 5.2, Fable 5.1, Mythos 5.2, Mythos 5.1, Opus 5.6, Opus 5.5, Sonnet 5.6, Sonnet 5.5, and Haiku 5.5.

**Prefix check.** A test that a returned thinking block still has the prefix it was produced under. It runs on the Claude API and on some cloud platforms, and it needs a model with preserved thinking at both ends: one must have produced the block, and one must be receiving the request. On the Claude API, models outside the group, such as Claude Opus 5, don't run it, and the blocks they produced aren't covered.

**Conversation check.** The name that the Claude API reference gives to the prefix check. The two terms mean the same thing.

**`is bound to a different conversation`.** The wording in the 400 error for a block that failed the prefix check.

**`signature`.** The place in a thinking block where a model with preserved thinking stores a fingerprint of that block's prefix. The API measures each block against this record, made at the time Claude produced the block. The request you sent just before has no role in the comparison.

**Unbroken run.** The ordering rule for the thinking you return. The blocks themselves aren't compared as content. However, every block you send other than the first must have the same preceding thinking block that it had originally. Given blocks 1 to 4, you can send 3 and 4, or 1 and 2, or none. Sending 1, 2, and 4 fails, because block 4 no longer follows block 3.